Before a Monday meeting, the finance lead at a software startup asks a simple question: across all the places the company markets itself, what came back for the money spent?

Helena by Enrich Labs, a Claude marketplace plugin linked to an autonomous AI marketing agent, includes analytics among its functions. It tracks cross-channel performance, meaning results across several marketing channels together. It reports on five measures: traffic, leads, conversions, CPA (cost per acquisition) and ROAS (return on ad spend).

She can ask in the chat for a report on those measures. CPA and ROAS speak to her spending question, while traffic, leads and conversions show the volume behind them. Helena works with the integrations already connected to the company's Enrich Labs account.